The scope of the `fto-triage` skill, found in the ip-legal plugin of Anthropic's claude-for-legal repository, is utility patents only. When a patent on the radar carries a `D` (design), `RE` (reissue) or `PP` (plant) prefix, the skill tells Claude to flag it and route it out rather than build a claim chart, meaning an element-by-element comparison against the claims. Plant patents are out of scope and go to plant-patent counsel. For reissues, the skill adds that they are treated as utility patents with extra flags.